A senior associate is handed a drafted AI policy to check and needs to trace where each borrowed rule came from and how current it is. The policy-starter skill from the ai-governance-legal plugin, in Anthropic's claude-for-legal repository, tells Claude to record every source the draft uses in a "Sources" block at the top of the output. Each entry gives the name, the URL, the date accessed, and what the draft took from that source.

A web search may not always be possible. In that case the reviewer note that accompanies the draft must say: "Could not run web search — draft sourced from training knowledge alone, verify against current versions of the cited sources before adopting." If the associate sees that line, he knows the cited material needs checking against current versions before adoption.